Two requests reach the tooling developer at a language school in the same week. The director wants live numbers on how staff use Claude. The operations lead wants Claude restricted to working hours and to a short list of approved models.

One service can handle both through Inference hooks, the Claude Enterprise feature that sends governed prompts to an organization-run AI security server before inference. As prompt telemetry, the server measures how the organization uses Claude at the moment of use. As a policy engine, it enforces the organization's own rules before the model runs, such as model allowlists, project-scoped restrictions or working-hours controls.

A request within the rules gets `{"action": "allow"}`, and one outside them gets a deny verdict with a `deny_reason`. Shadow mode lets the developer observe verdicts on live traffic without acting on them first.